Terraform validation runs in more situations than a plan that sends a request: it covers imported resources whose block omits an argument or nested block, `plan -generate-config-out`, and `plan -destroy`, and some values are still unknown while planning. A new plan-time error in the Anthropic Terraform provider must leave each of these behaving as on the base branch. Since `ModifyPlan` knows the planned action, it can be the right place for the error instead of a validator. The repository's REVIEW.md states the condition this way: the moved error fires only on a plan that would send the failing request.